The grader in Outcomes, a beta feature of Claude Managed Agents, is a second agent that checks an artifact against a rubric. In the Claude Cookbook's example (default model `claude-sonnet-5-5`), it rejected a sec.gov citation for EVgo's net loss. The cited document was an 8-K Exhibit 99.1, an earnings press release filed with the SEC, while the rubric required a 10-K or 10-Q. Had the rubric not made that distinction, the loop would have ended one pass early with a worse brief. Results will likely differ on other runs.